**Dashboard preview should show only Claude's opening text block**

*PHP, Anthropic SDK. My loop echoes every text block in the response. I need the first one and nothing after it.*

Add `break;` right after the `echo`, inside the type check:

```php
foreach ($message->content as $block) {
    if ($block->type === 'text') {
        echo $block->text;
        break;
    }
}
```

The loop passes over non-text blocks such as a `ThinkingBlock` or `ToolUseBlock`, prints the first block whose type is `'text'`, and exits. With `break;` removed, the same loop prints all the text blocks, which is the behavior you have now. Avoid the shortcut `$message->content[0]->text`. The first block and the first text block are not always the same, and that expression throws if a `ThinkingBlock` from extended thinking sits at index zero.